**Walk me through getting claude.ai project IDs as a downloadable file. I'm handing the steps to a colleague who doesn't code.**

Your colleague needs a role that can view spend by project. The steps:

1. In claude.ai, open **Organization settings** and go to the spend by project or tag page.
2. Group by project and choose a period, up to the last 30 days.
3. Use **Export CSV** and read the **Project ID** column.

The file includes classic projects and projects in the new projects experience, as long as they had spend in that period. Any project that isn't open to your whole organization appears as **Private project** in place of its name. The IDs work with the project tag endpoints (beta, header `ce-project-tags-2026-10-09`).